**Q: I remember getting an MCP server back in Claude Code by clicking Reconnect after a policy change knocked it out. That trick doesn't work anymore. What happened?**

That was the behavior of older versions. Before Claude Code v2.1.257, **Reconnect** and re-enable in `/mcp` could connect a server that a mid-session policy update had blocked. From v2.1.257, when a setting that restricts MCP servers blocks the server, Claude Code refuses those actions and shows `MCP server <name> is blocked by enterprise managed policy`.

To use the server again, the blocking setting has to change. Check your own user and project settings files, and ask your administrator which managed setting applies if yours don't explain it.